**Q: My company delivers some MCP servers through managed settings. If I install a Claude Code plugin that hooks `tool.list`, can it hide those tools from the model?**

No, not where the sec-default mod is seated. sec-default is the security-default mod that ships inside Claude Code (source in `mods/sec-default` of anthropics/claude-code). Whatever the `tool.list` hooks answer becomes the session's tool pool, for the model and for every agent. sec-default lists three groups exactly as the organization's own tiers listed them: tools of the organization's managed MCP servers, tools of the plugins the organization seats itself, and tools of the MCP servers those plugins' manifests declare. A plugin you installed runs in the user tier and can neither remove one of those tools nor reword it.